Curators at a science museum want to label single Claude conversations with an exhibition code, and the museum's C# developer has been emailing administrators to ask which labels permit that. Claude Platform answers the question through List Project Tag Keys. Call it with an Enterprise Admin API key that has the `read:project_tags` scope, and check each tag's `allow_on_chats_and_sessions` field. When the field is `true`, members can add that tag to chats and sessions. The C# and Go SDKs name the field `AllowOnChatsAndSessions`, and the Java and PHP SDKs name it `allowOnChatsAndSessions`.

Tags added this way can be included in the usage and cost reports (beta, header `analytics-usage-cost-2026-08-24`) by using `claude_apps` in place of `claude_project`, as in the group-by form `group_by[]=tags.claude_apps[exhibition]`.